`ClaudeSDKClient` is the client for bidirectional streaming conversation in the Python SDK now known as the Claude Agent SDK. It first appeared in version 0.0.16, when the library was named the Claude Code SDK. A restriction followed in version 0.0.22: from that release, `ClaudeSDKClient` could no longer be run in different async contexts.